Charts make a retired schoolteacher's eyes glaze over, yet she suspects she is still paying for something she stopped using long ago. The design goal behind Rowan, Rocket Money's text-message financial assistant built on Claude, fits her case. Chase Adams, the company's VP of AI Engineering, told Anthropic: "I don't want to make anyone open a dashboard or read a graph." In his description, Rowan should be the thing that notices a subscription the user forgot about, or flags a charge that looks off, and just tells them. The noticing is meant to be the assistant's job, so she would hear about the problem without hunting for it. Adams summed up the intended experience as getting the value without having to think about it.